When Claude works alongside a team as a teammate in Slack, the product is called Claude Tag. The things it can reach there, for example a repository or a connector, are grouped under a name and made usable in a Slack channel or a whole workspace. Such a named grouping of access is a Claude Tag Bundle.